**No public URL for my PDF. Am I stuck?**

*The contracts I want Claude to read sit on a file server with no link I can hand out. Does the Messages API need one?*

It doesn't. Encode the file as base64 and put it in a `document` content block, and the PDF travels inside the request body. The `source` object takes three keys: `type` set to `"base64"`, `media_type` set to `"application/pdf"`, and `data` holding the encoded string. In the Python SDK the block looks like this, where `pdf_data` is that string:

```python
{
    "type": "document",
    "source": {
        "type": "base64",
        "media_type": "application/pdf",
        "data": pdf_data,
    },
}
```

The encoded data counts toward the request size limit, which is 128 MB on the first-party Claude API and varies by platform. The file must be a standard PDF without a password or encryption.